More tokens went to coordination than to actual work in one experiment Anthropic described in January 2026, where subagents were assigned the software development roles of planner, implementer, tester and reviewer. Dividing agents by problem type in this way forces them to relay information to one another, and some fidelity is lost at every handoff. "Building multi-agent systems: When and how to use them," the Anthropic article that reports the result, calls this failure mode a "telephone game."